A novelist's research companion declines one request while it is still gathering background material for a chapter. The gathering seems to stall without any visible failure, and the developer wonders whether rephrasing will wipe out the work in progress.

The app uses Claude Managed Agents (beta) with async tools, in which scripts make the agent's tool calls. A refusal on the primary thread is a stop with a particular effect: new calls fail, and they fail with no event. This lasts until the agent gives a response that isn't a refusal.

Sending the rephrased request is safe for the running work. The next message leaves the scripts open, and the agent can read it before they end, so the app has no need to wait for them. Once the agent responds without refusing, the refusal no longer blocks new calls.